**Q:** So, I always assumed you had to beg the model in the prompt to "please answer in JSON" and then deserialize the text yourself. Is that still how it's done in the Anthropic Rust SDK?

**A:** There's a typed route. Enable the SDK's `schemars` Cargo feature and call `parse()` with your type in place of `create()`. It makes Claude reply with JSON matching that Rust type and deserializes it for you. The type must derive `serde::Deserialize` and `schemars::JsonSchema`, and the value comes out of `reply.parsed_output?`:

```rust
// cargo add anthropic schemars serde --features anthropic/schemars,serde/derive
#[derive(serde::Deserialize, schemars::JsonSchema)]
struct Order {
    product: String,
    /// Unit price in dollars
    price: f64,
}

let params = MessageCreateParams::builder()
    .model(Model::ClaudeOpus5_6)
    .max_tokens(1024)
    .messages([MessageParam::user("Extract the order: one stapler for $7.25")])
    .build();
let reply = client.messages().parse::<Order>(params).await?;
let Order { product, price } = reply.parsed_output?;
```

This feature is called structured outputs. The Rust SDK itself is in beta.